**When a blocked reply hides a chat from search results**

If Claude searches a user's other chats and tasks in Claude Desktop on third-party (3P) and one of them doesn't appear, check whether a reply in it was blocked. From Claude Desktop 20.3155.0, such sessions are omitted from the results unless a further attempt made it past the block. The rule covers chats and tasks that a safety check stopped.